The board has approved Lena's job-training program, and the planning workbook she made with Claude covers goals, budget and measurement. It doesn't yet say what happens in which order, so she has been shuffling sticky notes along a wall.

Claude can add a first-year implementation timeline to the toolkit as a follow-up in the same conversation. Lena asks for a new sheet in Gantt-style format, where phases are laid out as bars across time:

```
Add a new sheet with a detailed implementation timeline. Break down
the first year into phases: planning/partnership development, staff
hiring and training, participant recruitment, program launch, and
ongoing operations. Include key milestones, dependencies, and
decision points. Use Gantt-style visual formatting.
```

The new sheet sits in the Excel workbook with the rest of the plan and helps get the program off the ground.